**`server_tool_use` in a Claude Messages API response**

`server_tool_use` is an object nested inside `usage` in a Claude Messages API response (`POST /v1/messages`). It holds two request counts, `web_fetch_requests` and `web_search_requests`. In the example response, the first is 2 and the second is 0:

```json
"usage": {
  "server_tool_use": {
    "web_fetch_requests": 2,
    "web_search_requests": 0
  }
}
```

The excerpt omits the other keys of `usage`, such as the token counts `input_tokens` and `output_tokens`, which sit at the same level as `server_tool_use`.